An escape-room booking company wants Anthropic to be able to fetch its SPIRE signing keys so that its puzzle-hint service can call the Claude API. The developer is unsure how much configuration this takes and who handles certificates.

SPIRE's OIDC Discovery Provider serves the discovery document and JSON Web Key Set over HTTPS, which `discovery`-mode Workload Identity Federation reads. It is a separate service, absent from a default SPIRE install. An `oidc-discovery-provider.conf` can be three parts long:

```text
domains = ["oidc-discovery.prod.example.com"]

server_api {
    address = "unix:///run/spire/sockets/private/api.sock"
}

acme {
    email        = "platform@example.com"
    tos_accepted = true
}
```

`domains` carries the hostname from SPIRE Server's `jwt_issuer`. `server_api` names SPIRE Server's API socket, which the provider must be able to reach. `acme` uses built-in support to terminate TLS; alternatively, the company can put the provider behind a load balancer that terminates TLS.